A data engineer named Ingrid sets Claude to work on a migration that depends on a long background script. Her worry is a familiar one: the script could hang, and Claude could sit waiting on it all afternoon. She has been setting a kitchen timer to remind herself to look.

Check-ins in Claude Code's `/goal` command cover this. A goal is a completion condition that Claude keeps working toward, and its evaluation waits while a subagent or background shell command is running. Once such work has kept the goal waiting for 30 minutes, which is the default first interval, a check-in is due. In it, Claude Code lists the running tasks and asks Claude to read their output, keep waiting if they're progressing, and fix or stop any that are stuck.

Ingrid should confirm her version first, since check-ins require Claude Code v2.1.234 or later.